**`fullscreen` without `inline` in `availableDisplayModes`**

An `availableDisplayModes` list that holds `fullscreen` but not `inline` makes Claude show a card in the conversation in place of the MCP App view, the rendered instance of the app's UI. When the user opens the view from the card, it appears in the side panel, or full screen where the panel can't open. Claude also tries to open the view in the side panel without a click when it calls the tool. The list goes in the second argument of the MCP Apps SDK `App` constructor:

```ts
{ availableDisplayModes: ["fullscreen"] }
```